**Pairing the Claude Tag workspace data source and resource**

`anthropic_beta_claude_tag_slack_workspace` appears twice here: the data source finds the workspace's `slws_` ID from Slack's ID, and the resource turns Claude on in every channel that sets no value of its own.

```hcl
data "anthropic_beta_claude_tag_slack_workspace" "main" {
  find_one_by = {
    slack_workspace_id = "T01ABCD2EFG"
  }
}

resource "anthropic_beta_claude_tag_slack_workspace" "main" {
  id = data.anthropic_beta_claude_tag_slack_workspace.main.id

  settings = {
    enabled = true
  }
}
```

The first apply irreversibly clears stored workspace settings not listed. In a newly connected workspace, check the Claude Tag spend limit beforehand. This Terraform support uses the beta Claude Tag API, for Claude Enterprise organizations only.